**Byte-level watchdog: covered connections**

Claude Code's byte-level watchdog, which aborts a stream when no bytes arrive, runs on the direct Anthropic API, on Claude Platform on AWS, and on gateway connections, including a custom `ANTHROPIC_BASE_URL`. For Amazon Bedrock `vnd.amazon.eventstream` responses it is opt-in:

```bash
export CLAUDE_ENABLE_BYTE_WATCHDOG_BEDROCK=1
```

It doesn't run on Google Cloud's Agent Platform or on Microsoft Foundry.